Someone working from an individual Claude Console account has a setup step to complete before using the Admin API, for example to pull reports from the legacy Usage and Cost API. The step is setting up an organization at `platform.claude.com/settings/organization`, the Organization settings page of the Claude Console. It is required because an individual account has no ability to create an Admin API key.